A promotional balance that doesn't move while purchased credit shrinks is something a Claude Console organization may notice after connecting a third-party app. The explanation is that certain promotional credits aren't usable for usage under linked billing, which is in beta. An account with no usable way to pay may see the app's Claude requests refused, and adding funds may not fix that immediately, because a purchase can take a while to apply.